**Self-test: is it inside Legacy ZDR?**

Assume that a company holds legacy zero data retention (Legacy ZDR), meaning that Anthropic does not store its Claude API prompts or responses at rest after responding, except where needed to comply with law or combat misuse. Decide each case before reading the answer.

**1. An engineer runs Claude Code with an API key from the company's ZDR-enabled Commercial organization.**
Inside. A Commercial organization is one under Anthropic's Commercial Terms of Service, as distinct from a consumer Claude account, and Claude Code used with its API keys is covered.

**2. The same engineer enables metrics logging in Claude Code.**
Partly outside. Productivity data such as usage statistics is exempted from Legacy ZDR and may be retained.

**3. At home, the engineer uses Claude Code through a Claude Max plan.**
Outside. Claude Free, Pro, Max, and Ultra are consumer plans, and the exclusion follows their customers into Claude Code as well as the web, desktop, and mobile apps.

**4. A colleague tests a system prompt in the Claude Console playground.**
Outside. No usage in the Claude Console is covered, playground included.

**5. The finance team opens Claude for Excel.**
Outside. That product is not currently ZDR-eligible.

**6. The backend switches to one of the Covered Models.**
It depends. Covered Models require 30-day data retention unless the organization qualifies to use them with zero data retention. Anthropic sets a Legacy ZDR rule for each such model, so look up the rule for the model you plan to call instead of assuming that the existing arrangement extends to it.